What remains on Anthropic's side after a Claude request caches its prefix? For the length of the entry's lifetime (its TTL), memory holds cryptographic hashes and KV, or key-value, cache representations, and prompt deletion follows expiry. Neither the prompts sent nor the outputs Claude returns are stored. This handling applies to prompt caching on `/v1/messages`, which is eligible for zero data retention (ZDR). The eligibility has an exception to keep in mind, as restrictions apply to Covered Models.